When a new feature and the privacy policy disagree, one of them has to change before launch. Typical disagreements are collecting a data type the policy never mentions, keeping data after deletion when retention is promised only "as long as your account is active," and sharing with an ad partner despite "we don't sell data," which might count as a CCPA sale. To catch these, the pia-generation skill in Anthropic's privacy-legal plugin (claude-for-legal repository) has every Privacy Impact Assessment compared with the policy commitments in the config CLAUDE.md and every mismatch flagged.